**Announcing that an MCP server's tools, resources, or prompts have changed**

When a tool is switched off, switched on, modified, or deleted, an MCP server announces it with `notifications/tools/list_changed`. With `@modelcontextprotocol/server`, v2 of the MCP TypeScript SDK, the notification comes from the object that the registration call returned. Keep the return value of `registerTool` and call `enable()`, `disable()`, `update()`, or `remove()` on it:

```typescript
exportTool.disable();
exportTool.enable();
```

Here `exportTool` holds the result of `server.registerTool(...)`. Resources and prompts work alike: the handles from `registerResource` and `registerPrompt` emit their own matching `list_changed` notification when changed. Servers mounted with `createMcpHandler` are the exception and publish through the handler.